`requests` is the array that forms the body of a Create a Message Batch call. Every entry holds a `custom_id`, used to match results to requests, and a `params` object with Messages API parameters such as `model`, `max_tokens` and `messages`:

```json
{
  "requests": [
    {
      "custom_id": "my-custom-id-1",
      "params": {
        "max_tokens": 1024,
        "messages": [{"content": "Hello, world", "role": "user"}],
        "model": "claude-opus-5-5"
      }
    }
  ]
}
```

The curl examples for the Claude API, Claude Platform on AWS and Google Cloud (Anthropic managed) all send this body with `anthropic-version: 2026-10-21`; their URLs and authentication differ.